Halfway through a rapid round of fixes, a mobile developer notices that Claude Code's replies have slowed down and the small `↯` icon has gone gray. He's about to restart the terminal, assuming something broke.

Nothing broke: he hit the fast mode rate limit. Fast mode, the high-speed configuration toggled with `/fast`, has rate limits separate from those for standard speed. When he reaches the limit, Claude Code handles it in order:

1. It falls back to standard speed automatically.
2. The `↯` icon turns gray to indicate a cooldown.
3. His work continues at standard speed and standard pricing.
4. Fast mode re-enables itself when the cooldown expires.

He has no need to act. If he'd rather not have fast mode return at its higher cost per token, he can run `/fast` again to disable it manually instead of waiting out the cooldown.